`$client->messages->createStream()` is the method in the Claude PHP SDK (`anthropic-ai/sdk`) that streams a response from the Claude API. It takes the model, the token limit and the messages, and returns a stream of events that a `foreach` loop reads one at a time. The named parameters shown here need SDK v0.5.0 or later.

```php
$stream = $client->messages->createStream(
    model: 'claude-opus-5-6',
    maxTokens: 64000,
    messages: [
        ['role' => 'user', 'content' => 'Write a haiku'],
    ],
);

foreach ($stream as $event) {
    // handle each event
}
```